"Who owes me money?" is enough to start, and so is "a customer is angry" or "I'm stressed about making payroll." A business owner who says something like this to Claude has no skill names to remember, because Claude picks the appropriate skill and guides the owner through it. This plain-words way of working is how Anthropic describes using its Small Business plugin.